**I only save Claude's reply to history inside my `tool_use` branch. A teammate says to move it higher. How high?**

Right below the error check. In a manual tool loop with the Claude Go SDK, the append follows `client.Messages.New` and its `err` test, ahead of any look at the stop reason or the tool calls:

```go
resp, err := client.Messages.New(context.Background(), params)
if err != nil {
    log.Fatal(err)
}
messages = append(messages, resp.ToParam())
```

Here `params` is your `anthropic.MessageNewParams`. With the line in that spot, both paths that loop again already have the reply recorded: resuming after `pause_turn` (a server-side tool hit its iteration limit) and sending tool results after `tool_use`. Inside the `tool_use` branch alone, a paused reply would be missing from the re-sent history.